**Q: Claude Messages API: how do I control whether a tool gets called at all?**

Use the `tool_choice` parameter, which has four types:

| Type | Effect |
| --- | --- |
| `auto` | Claude decides whether to call a tool. This is the default. |
| `any` | Claude must call one of the provided tools. |
| `tool` | Claude must call the tool you name. |
| `none` | Tool calls are prevented. |

To block tool calls for a request, send:

```json
{
  "tool_choice": { "type": "none" }
}
```

The two forcing types, `any` and `tool`, aren't available everywhere. They return a 400 error on Claude Fable 5.2 and 5.1, Claude Mythos 5.2 and 5.1, Claude Opus 5.6 and 5.5, and Claude Sonnet 5.6 and 5.5. Manual extended thinking (`thinking: {"type": "enabled"}`) also rules out forcing on every model.